Classmethod, a Japanese cloud integrator, used Claude Code to finish work that had sat in its backlog for a long time. Anthropic's customer story names three examples of these long-standing items: rich admin dashboards, Grafana MCP chat applications, and dark mode implementations. With Claude Code, the story says, these finally became reality.